Uploading, downloading and sharing Webex files from Claude each have a tool named for the action: `webex-upload-file`, `webex-download-file` and `webex-share-file`. A separate tool, `webex-manage-webhook`, appears in the same tool list. All four belong to the Webex Suite MCP, the integration that the Claude marketplace offers under the listing Webex for Claude.